`hosting/server.py` is a FastAPI application of roughly 100 lines in the Claude Cookbook recipe "Hosting your agent". Its scope is deliberately narrow: it accepts follow-up messages for a Python Claude Agent SDK research agent and resumes the right session, meaning the stored conversation, for each request. It does nothing beyond that. In particular, it contains no authentication of its own, so a gateway placed in front of it has to authenticate callers.